Hundreds of small operational actions, together worth millions, go undone at large retail and CPG companies, according to Anthropic's case study on Duvo. Teams have time for their top 20 suppliers and the most pressing problems, and the long tail is left alone. The cause is a shortage of hours in the day, since the teams already know what should be done. Duvo, the startup that builds AI agents for these operations, calls such unrun processes "abandoned work."